**Q: I'm new to generating Word files from JavaScript. I'd love a line near the top that jumps the reader to a spot further down in the same document. Is that possible with `docx`?**

Yes, and it takes two pieces: an `InternalHyperlink` and a bookmark, which marks the destination paragraph. The link's `anchor` value matches the bookmark set on the target Paragraph. Anthropic's resume-generator demo (in the anthropics/claude-agent-sdk-demos repository) shows it this way in its `docx-js.md` tutorial:

```javascript
new Paragraph({
  children: [new InternalHyperlink({
    children: [new TextRun({ text: "Go to Section", style: "Hyperlink" })],
    anchor: "section1"
  })]
}),
new Paragraph({
  children: [new TextRun("Section Content")],
  bookmark: { id: "section1", name: "section1" }
}),
```

In that example, `"section1"` appears three times: as the link's `anchor`, and as both the `id` and the `name` of the target paragraph's `bookmark`.